One morning the monitoring dashboard for a real-estate listing generator shows no new Claude traces. The on-call developer cannot tell whether traffic stopped or the traces are failing to arrive, and his only check so far is refreshing the dashboard.

His organization uses OpenTelemetry API tracing on Claude Platform, which is set up by adding a telemetry destination. The telemetry destinations API, a beta API at the organization level, lets him examine that destination from code. Its responses include two fields that matter here: `state` and `delivery_health`.

He can use the API's list and test requests and inspect those fields in the responses that carry them. The response fields, including `state` and `delivery_health`, are described at `https://platform.claude.com/docs/en/api/beta/organization/telemetry_destinations.md`.